**Is `current_value == "On"` a reliable check?**

*My alert fires when a Compliance API Security posture control stops reporting `current_value` of "On". It works today. Anything wrong with it?*

It depends on wording that isn't stable. Both `current_value` and `desired_state` (the recommended value) are English display text, so strings like "On" and "Off" can be reworded.

For comparisons in code, take the control's `setting_name` and look up the entry with that `name` in the effective settings of the same organization. Three cases need handling:

- `setting_name` is `null` when the control reads no effective-settings entry, which leaves nothing to look up.
- A non-null name can still match no entry.
- Two controls can have the same `setting_name`, so one setting may map back to more than one control.